Dispatchers at a courier firm can't get into their route-planning console with a Claude account. The console handles logins with Spring Security's OAuth 2.0 login, which here expects RS256, while the header of the rejected token shows `alg` as ES256.

That header value is normal. Sign in with Claude, currently a Beta Service whose behavior can change, has Anthropic sign each ID token with ES256 unless the app has been switched to RS256 in the Claude Console. The fix belongs on the Spring side: configure a resolver that returns ES256 as the expected algorithm. Spring Security covers this under Advanced Configuration for OAuth 2.0 login, at https://docs.spring.io/spring-security/reference/servlet/oauth2/login/advanced.html. The resolver affects only which algorithm Spring Security accepts. Anthropic's signing stays the same, and the app's setting in the Claude Console needs no change.